"Zero-touch connector setup for the end user" is how Anthropic describes an arrangement in which an MCP (Model Context Protocol) connector is already present when a person first opens Claude. It works because an admin authorizes the connector a single time and access passes to users through their existing identity provider groups and roles. The Claude feature that produces this result is enterprise-managed authorization.